A knitting-pattern app's developer wants to keep her organization-management login apart from the login she uses for daily coding against Claude. She also wants to know what the admin login will touch before she runs it.

The `ant` CLI for Claude Platform stores sign-ins as profiles, and this command uses a separate one:

```bash
ant auth login --profile admin --admin
```

`--profile admin` names the profile. `--admin` adds the `org:admin` scope to whatever scopes the sign-in already requests, and she needs the admin role in the Claude Console organization to get it.

The separation has a limit. The command also makes `admin` the active profile, and her other shells use that profile too. Any client in them that relies on the active profile, such as the `ant` CLI, can run as an admin until she switches back, for example with `ant profile activate default` if `default` was active before.